Noor leads a Model Context Protocol (MCP) Working Group with a rough idea that touches several other groups' work. She worries about spending weeks on a full write-up only to hear that the direction was wrong from the start. Pre-review, defined in MCP's SEP-3398 (accepted 2026-10-14), fits her case. It is an optional discussion of direction, dependencies, and major concerns, held before anyone invests in a complete proposal.

A Working Group lead such as Noor may request it, and so may the Core Maintainer designated to represent the Core Maintainer group. Her queue entry can link to an initial proposal with no upstream SEP number and no completed group approval. The meeting falls within the Core Maintainer review window. She leaves with guidance and nothing more: pre-review does not accept the SEP, the project's formal proposal, and it reserves no scope in any release.